**Assigning the work comes third**

Handing out the work on a creative project that may involve AI waits until two things are settled: you know which problem you are solving, and you understand the tool. Claude Academy's AI Fluency for Creative Work course labels those earlier steps Problem Awareness and Platform Awareness. The assignment step that follows them, closing the three-part Delegation sequence, is named Task Delegation.